Someone whose admin manages plugins may want a product requirements document (PRD) from Claude Cowork before the spec-writing plugin is available to them. There is no need to wait. An ordinary prompt does the job: it asks Cowork to interview the user about the problem, who hits it, the constraints and how success would be measured, and then to draft the PRD. The step being skipped is adding the Product Management plugin, whose `/write-spec` skill is a starting point and not a requirement.